The systems manager at a building contractor maintains project-tracking software that is older than some of his staff. He wonders whether any outside firm working with AI has replaced something similar, and how long the job took.

Anthropic cited a comparable case when it announced the reseller program for the Claude Partner Network, under which local partners sell Claude to their customers. According to Anthropic, one of the program's launch partners rebuilt a 20-year-old project management system for a construction company in seven months.

Anthropic offered the project as an example for its statement that partners in Japan and Korea have delivered some of the most sophisticated Claude deployments. The seven months describe that single project, so the manager can treat the figure as one reported result when he talks to partners about his own system.